Working on a train with patchy internet, the developer of a board-game rules explainer is sizing how much a lower effort setting might cut from its Claude API spend. Anthropic's Cost Optimization page won't load, but he half remembers a figure for the model he uses.

A lever's savings ceiling has two inputs. One is the workload's own spend components, measured or estimated. The other is the set of measured expectations quantified on the Cost Optimization page. Per-model figures change with each model release, so any such number has to come from a fetched copy of that page, and his recollection does not qualify. Because the fetch failed, he carries the effort lever as a relative bucket, such as "medium", with no specific figure. Once the page loads, he can apply its figures to his spend components and quote the ceiling in whichever unit his data supports.